**Tracking field changes and spend in a Managed Agents session**

A client that mirrors the settings of a Claude Managed Agents session learns about changes through an event listing just the modified fields and none of the unchanged ones. That event is `session.updated`, and it is emitted only if one or more fields actually changed. Seeing `budget: null` in it indicates a budget removal. For cumulative usage and tracked list cost, the client reads the snapshot delivered as `session.usage`.